A deploy or release checklist can be available in Claude Code with nothing more than its name and description loaded when the session begins. The rest enters context on invocation, which happens through a slash command or an automatic match to the task. Anthropic's mechanism for such procedural workflows is the skill: a folder in `.claude/skills/` holding instructions, scripts and resources, with a `SKILL.md` file that supplies the name, description and body.